Staff often wonder who can see what they type into their organization's Claude account. On Team and Enterprise plans, colleagues by default see a conversation or file only when it has been shared, and by default none of it trains AI models. It is not sealed off entirely, though: the Primary Owner is able to export every conversation, and Anthropic may process the content internally, for example for safety-related review, product support or incident response. The defaults come from Anthropic's commercial terms, and the Data Processing Addendum covers that internal processing.